**Q: I figured the Claude Tag console's connection check would test my token endpoint when I connect it, and that this is the same thing as the subject check. Right?**

A: They are two separate things, and only one applies to your token endpoint. The **subject check** is work your own authorization server does: for every identity token Claude presents, it confirms that the token belongs to your organization. The **connection check** is a probe that the Claude Tag console runs when a gateway is connected, a gateway being a service of yours that verifies the identity token on every request. The connection check doesn't run for token endpoints, so connecting an authorization server won't trigger it. The subject check stays your server's job on each token.